A student maintaining her class's fork of an autonomous app-building agent sees one automated GitHub job fail while the others pass. The failing one checks whether a running session is still healthy, and it complains about permissions. She asks why only this job is refused.

LEARNINGS.md in the archived anthropics/riv2025-long-horizon-coding-agent-demo repository describes the same case. The `check-session-health` job in the workflow `issue-poller.yml` failed with:

```
AccessDenied: User ... is not authorized to perform: cloudwatch:GetMetricStatistics
```

The job used the IAM user's credentials directly, with no `role-to-assume` setting, the option that makes a job switch to an IAM role. That user held only two permissions, `sts:AssumeRole` and `sts:TagSession`, so reading CloudWatch metrics as that user was denied. Every other workflow job correctly assumed a role through `role-to-assume`; the health check was the only one missing that step.